Overlapping group memberships have a fixed outcome in single sign-on for a self-hosted Claude Managed Agents server: the caller receives the highest role among the pairs that match. Those pairs are the `group` and `role` items in the `roles` field of the OpenID Connect issuer's `auth.issuers` entry. A caller in `ops-oncall` matches the exact name `ops-oncall`, the pattern `ops-*` (any run of characters) and the pattern `ops-oncal?` (a single character). Someone whose groups fit none of the pairs falls back to the entry's `default_role`, provided the entry sets one.